# How to build a session sidebar and chat pane with the Claude Agent SDK (Python)

The Claude Agent SDK saves each conversation as a JSONL transcript on disk. Its session management functions, available in `claude-agent-sdk` v0.1.51 and later, read those transcripts back for your UI.

**1. Render the rows.** `list_sessions()` returns one `SDKSessionInfo` metadata object per session. Its fields include `session_id`, `summary`, `last_modified`, `git_branch`, `tag` and `custom_title`. Divide `last_modified` by 1000, because it is in milliseconds. The branch, tag and custom title can be empty, so give each one a fallback.

```python
from datetime import datetime
from claude_agent_sdk import get_session_messages, list_sessions

DEMO_DIR = "/path/to/project"  # the cwd the sessions ran under

for s in list_sessions(directory=DEMO_DIR, limit=20, offset=0):
    when = datetime.fromtimestamp(s.last_modified / 1000).strftime("%H:%M:%S")
    print(s.session_id[:8], s.custom_title or s.summary, when,
          s.git_branch or "-", s.tag or "-")
```

**2. Fetch more rows on scroll.** Show the first page when the picker opens, and request the next one as the user scrolls:

```python
page_2 = list_sessions(directory=DEMO_DIR, limit=20, offset=20)
```

**3. Open the clicked session.** Pass the row's ID to `get_session_messages()`, which rebuilds the message chain from the transcript and hands back the user and assistant turns in order. The call only reads a file, so no running agent is required.

```python
clicked_id = page_2[0].session_id
opening = get_session_messages(clicked_id, directory=DEMO_DIR, limit=50, offset=0)
```

**4. Load long conversations in windows.** `get_session_messages()` also takes `limit` and `offset`. Message offsets count chronologically from the oldest message, so the call above returns the start of the conversation. A chat view that opens on the last 50 messages needs an offset near the end of the session, and it fetches older pages as the user scrolls up.